`claude_code_runner_pool_created` is an activity type listed by the Compliance API endpoint `GET /v1/compliance/activities`. It records that a self-hosted runner pool for Claude Code was created. Two string fields describe the new pool: `display_name`, the display name the pool was created with, and `runner_pool_id`, the pool's identifier, which looks like "ccpool_01HX...". The response object is `ClaudeCodeRunnerPoolCreated`.